Together, `server.addr` (`CMA_SERVER__ADDR`) and `server.max_connections` (`CMA_SERVER__MAX_CONNECTIONS`) define where a self-hosted Claude Managed Agents server listens and how many connections it holds open there at once. Their defaults are shown here, where `0` means no limit:

```yaml
server:
  addr: 127.0.0.1:8400
  max_connections: 0
```

Once a limit is set and reached, a new connection waits until another closes or its client gives up. Event streams, worker polls, and health probes all count toward it. On Kubernetes, a pod whose probes wait too long gets restarted by the kubelet.